Session budgets give Claude Managed Agents a hard, dollar-denominated cap on one session, enforced by the platform. The `budget` is set at session creation, and its amount is an integer string in cents, so "500" is $5. In Python:

```python
session = client.beta.sessions.create(
    agent=AGENT_ID,
    environment_id=ENVIRONMENT_ID,
    budget={
        "type": "limit",
        "max_list_cost": {"amount": "500", "currency": "USD"},
    },
)
```

Consumption is priced at public list rates, and the request that crosses the cap completes, so the final cost can exceed it. The Messages API `task_budget` is another feature: advisory and measured in tokens.